The `fallback_message` entry identifies a turn that the fallback model answered even when the response holds no `fallback` block. In server-side fallback, the Claude API beta that retries refused requests on another model, this combination comes from sticky routing, which sent the turn straight to the fallback model. No model declined on that turn, which is why the `fallback` block is absent.